Sven runs a two-person consultancy, and his partner has raised a question about Anthropic's terminal coding assistant: once feedback from their sessions is collected, what protects it, and is it used to train models?

In the README of anthropics/claude-code, Anthropic states that it has implemented several safeguards to protect the data of people using Claude Code, its agentic coding tool. The ones it names are limited retention periods for sensitive information, restricted access to user session data, and clear policies against using feedback for model training. The third item speaks to the partner's training question. Anthropic introduces the list with the word "including", so these three are examples from a larger set.

The README's account is brief, and it sends readers to two documents for full details: Anthropic's Commercial Terms of Service (https://www.anthropic.com/legal/commercial-terms) and its Privacy Policy (https://www.anthropic.com/legal/privacy). Sven forwards both links to his partner.